**Q: I assumed hooks had nothing to do with `/steward` in Claude Code, but it refuses to start and points at my project's settings file. Why?**

Hooks do matter here. A watch, the ongoing work that Claude does on a pull request after `/ship` reviews it or after you type `/steward`, isn't started in a project whose hook could approve commands. A typical case is a `PreToolUse` or `PermissionRequest` hook on shell commands, defined in the checkout's `.claude/settings.json`. You don't have to hunt for the culprit, because Claude's message identifies the file and explains the change to make. Follow those instructions, then start the watch again.